Credit tokens determine whether client-side fallback can carry on with a stream. The client-side fallback middleware, in beta on Claude Platform, retries refused requests on listed models, but in a stream it needs a credit token to continue, and some refusals come without one. The stream then ends in the refusal while fallback models remain unused. The cases where this occurs vary by SDK. Either retry the request without streaming or handle the refusal in your own code.